An export job that collects only the last hour of Compliance API activity can miss records of human access by Anthropic personnel. Those records may take up to 2 business days after the access to show up in the Activity Feed. Widening the lookback window to match, for both scheduled exports and SIEM (security information and event management) alerts, accounts for the delay. The timing applies to Access Transparency events, which should never be assumed to arrive in real time.